**We use a lot of subagents and background sessions in Claude Code. Should I write a cron job to sweep up the worktrees they leave lying around?**

You rarely need to clean these up by hand. Worktrees that subagents and background sessions leave behind can be removed automatically by Claude Code once both of these are true:

* The worktree is older than `cleanupPeriodDays`.
* The worktree holds no work.

A leftover checkout that still contains work doesn't meet the second condition, however old it is.

The case that does fall to you is a `claude -p --worktree` run. Such a run exits without asking, so remove its worktree with `git worktree remove <path>`.